Can this tool call still receive output, or is it closed? On the Claude Messages API, one field of the result block answers that. A call that remains open for further results is marked `running`. A closed call is marked `completed` or `failed`, and the difference between those two is whether it ended with an error. The field is `status` on the `tool_result` block, which async tools use so that slow custom tools can report later. A running result needs Claude Opus 4.8 or a newer model, and the field isn't allowed in batch processing.